The span reference for OpenTelemetry on Claude Platform is published at `https://platform.claude.com/docs/en/api/opentelemetry/spans.md`. It defines three things: the name of each span, which spans are its parents and children, and the attributes that the span carries. It is a page of its own, apart from the OpenTelemetry overview and the setup pages for SDK tracing and API tracing.